**Decision guide: adapting Claude for an interactive, personalized product**

The guidance below reflects the Claude 3-era documentation recorded in the Claude Cookbook guide "Retrieval augmented generation", published July 2, 2024.

*Which capability does the product need?* For a chatbot, such as a customer support bot or an educational AI tutor, the relevant capability was question answering. For personalization, it was text analysis, which understands sentiment and preferences. A support bot that answers questions and also takes a customer's sentiment into account draws on both.

*Prompt engineering or fine-tuning?* Prompt engineering, which means improving the input that the model receives, had two stated advantages. It keeps the model's general knowledge intact, while fine-tuning risks catastrophic forgetting, the loss of that general knowledge. It is also more effective at helping a model understand and use external content, such as documents retrieved from a knowledge base. A bot that answers from retrieved support articles is a case where the second advantage applies directly.

*How can the reply itself be steered?* With Claude 3-era models in the Messages API, a developer could place text in the `content` parameter of a message whose role was `"assistant"`. That text pre-filled Claude's response and so shaped or guided the output.

*What comes before measuring a classifier?* If the text analysis takes the form of classification, two things precede running an evaluation with Claude: developing test cases, and consulting Anthropic's guide to developing test cases.